**Avinash Vishwakarma on Claude Platform on AWS**

Avinash Vishwakarma, a Chief Architect quoted on Anthropic's "Claude on AWS" page, said Claude Platform on AWS gave his company "the canonical Anthropic API with AWS as the access layer." The result, he said, was full feature parity and day-one access to new model capabilities. He called support one of the best parts and said it felt like one team across both companies rather than two separate relationships.